A market research startup wants one model to plan a report on dozens of competitors and hand each company to a separate worker. The founder needs the work done quickly and has never looked at which model the workers run on.

Claude Fable 5.2 suits the lead role: early testers had good results with it as the planner and orchestrator for other models. The workers are subagents, agents that the lead model starts and delegates to. Delegation can speed up work that runs well in parallel, such as independent company lookups.

Cost needs attention, because subagents can account for a large part of what a session costs. Before launch, the founder should check which model the subagents use by default in his setup.